A game studio uses Claude Opus 5.5 to patch its build tooling. After reading that a larger reply limit scored lower in one test, the lead developer wonders whether giving the model more room makes it worse.

The numbers come from Anthropic's output-cap measurement on about 130 internal repository tasks, where the output cap is the maximum number of tokens per turn. At its default effort, `medium`, Claude Opus 5.5 solved 57.6% at 16,384 tokens (the average of two runs), 75.6% at 64,000 and 68.9% at 128,000. The last two figures are single runs, and neither cap cut off any attempt, so the cap does not account for the gap between them. The studio has evidence for moving above 16,384 tokens, but none that 128,000 harms Claude Opus 5.5.